Turning off a Google Cloud project's customer-managed encryption key control through the Claude API removes all regions' keys at once, and turning off customer-owned storage likewise removes all regions' buckets. Both actions use the beta Update Google-Managed Project Data Controls endpoint. The caller picks `cmek` for keys or `storage` for buckets and sets that parameter's `type` to `"disabled"`, as in this request body for the key control:

```json
{ "cmek": { "type": "disabled" } }
```